Akemi is a consultant with three clients. One buys its cloud services from Amazon, one from Google and one from Microsoft, and each wants Claude reached through its own provider in automated jobs.

She can use the same GitHub Action for all three. The Claude Code Base Action (`anthropics/claude-code-base-action@beta`), which runs Claude Code within GitHub Actions workflows, has one input for each provider:

- `use_bedrock` selects Amazon Bedrock.
- `use_vertex` selects Google Vertex AI.
- `use_foundry` selects Microsoft Foundry.

All three use OIDC authentication. All three are optional and default to `'false'`, so the action uses none of these providers until one is switched on. For each client, Akemi turns on the matching input in the step's `with` block and leaves the other two at their default.